The Compliance API Activity Feed serves an Access Transparency event only after the event has been appended to the transparency log (beta), provided the organization's log exists and the organization is enrolled. If a fault stops the feed from obtaining `transparency_log_leaf_index`, the event's position in the log, the feed delays the event and does not serve it without one. Nothing is lost: the event is already in the log and appears, index included, once the fault is remediated.